Prompt caching is an optimization feature for Claude requests, taught in the Claude Academy course "Claude with Google Cloud's Vertex AI". It makes requests cheaper and faster when the same content goes to Claude repeatedly. On the initial request, Claude processes the content marked for caching and writes the result to the cache. Follow-up requests that include exactly the same content read from that cache and skip the processing step. The match has to be exact, since a change of even one character invalidates the cached entry.